**Strange one: a managed MCP server shows as connected in Claude Desktop, yet its tool calls fail. Wouldn't the app ask for a new sign-in if the token were the problem?**

Not always. Search `main.log` for `mid-session refresh did not rotate` with an OAuth error code such as `invalid_request` as its `reason`. That entry means the identity provider refused a token refresh with an error that Claude Desktop treats as temporary. The app therefore keeps retrying the refresh and doesn't prompt the user to sign in again, while the server still appears connected. Open the identity provider's sign-in log, find the refused request, and correct whatever it reports.